**Q: We use the automatic import in Claude Desktop. Do people still have to confirm every copied session, and what happens to scheduled tasks set to skip approvals?**

From Claude Desktop v5.11492.0 (2026-11-12), most copied sessions needed no confirmation. With `automatic3pImport` in the `claudeAiImport` managed configuration key, most Cowork and Chat sessions copied by that version or later continued with no prompt to confirm.

A scheduled task on Auto or Skip all approvals arrived on Auto. That depended on the `autoModeEnabled` key, and the condition differed by task type. A Cowork task needed the key set to `true`. A Code task needed only that the key was not set to `false`, so an unset key was enough for Code tasks but not for Cowork tasks.